Skills in Anthropic's Claude for Manufacturing plugin need one authoritative place to look up a plant's configuration, and they find it by heading match. The heading they look for is `## Plant context`, a memory block produced by the plugin's `onboarding` skill. The fields and format of that block follow the schema kept in the onboarding reference file `reference/config-profile.md`.